**Listing plugins by hand in PHP or cURL**

Zero rows in a response from `GET /v1/organizations/plugins` do not prove that the list is finished, and neither does a page shorter than `limit`. PHP code and cURL scripts calling the Plugins API for Claude Enterprise must send each page request themselves, forwarding the cursor as `page`. Other SDKs' iterators and the CLI handle this automatically, though the CLI does not with `--format raw`. The signal to trust is `next_page`: while it is set, ask for another page.